**What does Anthropic do with the hashed name and email on a Claude API user profile? And could I switch to a different hash function halfway through?**

The `name_hash` and `email_hash` fields in `external_user_details` let Anthropic see which of your user profiles share a name or an email address. You choose the hash function and compute the values yourself.

Switching midway would break that comparison. Only values computed the same way match, so an address hashed with your old function won't line up with the same address hashed with the new one. Use one function for every user profile. Handle case and whitespace identically too: if you lowercase or trim the input for some user profiles, do it for all of them.